Somewhere in the past month, a tax-form explainer built on the Claude API gained several points on its eval and then lost half of them. Its two developers disagree about which edit did what, and one has just retried an idea the other already abandoned.

Their loop was not the problem. Eval hill-climbing, reached through the `/claude-api hillclimb` command, is mechanically simple: run a fixed eval (scored test cases), read the failures, change the codebase, run again. Whether it works depends on discipline, and this team lacked two parts of it:

- Knowing which change produced which effect.
- Keeping a clean record of everything tried.

With both in place, the drop would point to a specific edit and the abandoned idea would be visible to each developer. The same discipline includes reading real transcripts and not tuning on the cases used for scoring.